**Q: Clever idea or bad idea: start a Claude Managed Agents session with a few memory stores, then detach and swap in others as the task moves along?**

That won't work. Memory stores, the beta feature that lets a Claude Managed Agents agent keep text documents across sessions, are fixed when the session is created. Every store the session will need has to appear in the `resources` array of the creation request, and neither adding nor removing one on a running session is supported. File resources are different in this respect, so don't carry that habit over.

There is also a ceiling of 8 memory stores for each session. Choose up to 8 before you create the session. If the work later needs a different set, attach that set when you create a new session.